**Network path of Claude custom connectors**

Custom connectors reach their remote MCP server from Anthropic's cloud, not from the user's device. This holds even in Cowork and Claude Desktop, which run locally. A server that sits behind a corporate firewall, lives on a private network, or isn't reachable over the public internet will fail to connect unless it uses an MCP tunnel. To resolve the failure, allowlist Anthropic's IP ranges in the firewall. On Enterprise plans, an MCP tunnel can be used instead.